`POST /v1/organizations/plugins` in the Claude Enterprise Plugins API checks some things immediately and one thing later. An upload that breaks the upload requirements is rejected with `400`, and a request body larger than 200 MB is rejected with `413`. The content scan is the part that comes later: if content scanning is on, a successful response has `content_scan.status` set to `processing`, and the verdict is delivered asynchronously.